To save typing, a university's desktop engineer put `*.co.uk` on the list of sites Claude may use in Claude Desktop's built-in browser. Claude still refuses the British supplier sites he meant to open, and adding `example.com` did not unlock `shop.example.com`.

Both results follow from how `builtinBrowserAllowedDomains` reads entries on third-party (3P) deployments, since version 2.2553.0. The key lists the sites Claude may use when `builtinBrowserDefaultDomainPolicy` is `block`. Entries are written like the plain entries of `allowedEgressHosts`, with two differences:

- `example.com` also covers `www.example.com`, but no other subdomain.
- `*`, `$packageManagers`, and a wildcard on a public suffix, such as `*.co.uk`, are ignored.

The engineer needs to remove the public-suffix wildcard and name the hosts he wants:

```json
{ "builtinBrowserAllowedDomains": ["example.com", "shop.example.com"] }
```